A demonstration followed by exploration on people's own tasks suits iteration, model selection, file uploads and web search in Claude's Chat. For Artifacts, thinking and effort, and connectors, a trainer links creating something with specifying its format and presents higher effort as "when you want Claude to think harder." For Projects, custom instructions and memory, the lesson shows that good Project setup changes all the conversations inside it. These three groups, ordered by how long their effects last, are the Basic, Middle and Lasting durability levels of Anthropic's Chat curriculum.